**anthropics/claude-plugins-community as a read-only mirror**

The deprecated repository anthropics/claude-plugins-community is described in its README as a read-only mirror of the community plugin marketplace for Claude Cowork and Claude Code. Inside it, the file `.claude-plugin/marketplace.json` serves as the list of community plugins available to install. That list is synced nightly from Anthropic's internal review pipeline. The repository is slated to be archived and then deleted.